What was the last activity event in a Claude organization? An organization that authenticates with a Compliance Access Key or an Admin API key can find out by asking the Activity Feed for a single record, using a key scoped with `read:compliance_activities`. The event arrives inside the `data` array of `Activity` records, and the reply also has `has_more`, `first_id`, and `last_id`. In cURL, this Compliance API request looks like this:

```bash
curl --fail-with-body -sS \
  -H "anthropic-version: 2026-10-21" \
  -H "x-api-key: $ANTHROPIC_COMPLIANCE_ACCESS_KEY" \
  "https://api.anthropic.com/v1/compliance/activities?limit=1"
```